**DNS rebinding and the MCP Inspector's session token**

A DNS-rebinding page would try to load the MCP Inspector web client's page and lift the session token, which guards the `/api/*` routes, out of it. Such a request is a same-origin `GET /`, and it arrives without an `Origin` header, which leaves the origin allow-list nothing to examine. A different control stops the attempt: the `Host` header allow-list, which is applied ahead of all routes, `GET /` among them.